`server.api_key`, with the environment variable `CMA_SERVER__API_KEY`, holds the server API key of a self-hosted Claude Managed Agents server. It has no default. Whether an operator has to supply it depends on `store.backend`, the setting that chooses where data is kept. With `postgres`, the key is required unless `auth.refuse_server_api_key` is `true`. With `memory`, it can be left unset: the server then generates a key, saves it in a file, and logs the path of that file.